**A new result arrives before Claude's reply is stored: which message holds it?**

Suppose a loop on the Claude Messages API has answered a slow tool call with a result marked `"status": "running"`, meaning the work continues in the background. The final result then arrives while the history still ends with that `user` message. No second message is added. The final result goes into the existing one and overwrites the earlier entry for the same call. Only a stored response from Claude after the last results leads to a fresh `user` message. This is the placement rule for history in a loop that uses async tools.